**Our retry dashboard has read zero since we moved to self-hosted Claude Managed Agents. Has the server stopped retrying?** *The metric counts sessions in `rescheduling`. We use the Go SDK.*

Retries still happen, but your metric can't see them. A self-hosted server never reports the `rescheduling` status. A session that is retrying stays `running`, so a filter on `rescheduling` always comes back empty.

Count `session.error` events whose retry status has the type `retrying`. In Go the field is `RetryStatus`. If other services read the same events, the name varies by SDK language: `RetryStatus` in C# as well, `retryStatus` in Java and PHP, and `retry_status` otherwise.